**Console URL for one Managed Agents agent?**

The CMA API reference in the launch-your-agent Claude Code skill gives this pattern for an agent in Claude Managed Agents (CMA):

```
https://platform.claude.com/workspaces/<workspace>/agents/<AGENT_ID>
```

Replace `<workspace>` with the workspace segment and `<AGENT_ID>` with the agent's id. The reference marks this link as "confirmed in use". That is firmer than its notes on the links for a single deployment or a single session, which it says to confirm on first click. If the workspace isn't known yet, the skill uses `default` for that segment, which resolves when the API key lives in the default workspace.